Two changes are required before an app in the Sign in with Claude beta receives a refresh token, the credential that gets a new ID token without returning the user to Claude. One is a setting and one is code. In the app's configuration, open the **Permissions** tab and switch on **Offline access**. In the Step 1 authorization request, include `offline_access` in `scope`. Users then see a further question on the approval page: whether the app may keep its access without their signing in again.